**Our config builder emits `[]` whenever a domain list has nothing in it. Surely an empty `blocked_domains` just means "block nothing" in Claude Managed Agents?**

It doesn't. Managed Agents (beta header `managed-agents-2026-04-01`) rejects an empty `allowed_domains` or `blocked_domains` list on `web_search` or `web_fetch` with a 400 `invalid_request_error`. For an empty allow list, the message includes `allowed_domains: Empty list of domains is ambiguous. Provide at least one domain or null.`

To apply no restriction, omit the field or send `null`. In Python, have the builder add the key only when it has domains to put there:

```python
blocked = []

entry = {"name": "web_fetch"}
if blocked:
    entry["blocked_domains"] = blocked
```

A list that is sent must hold 1 to 64 domains.